Section 9.4.8, Tabulation of Individual Participant Data, is one of the shortest parts of the NIH/FDA clinical protocol template included with the clinical-trial-protocol skill in Anthropic's anthropics/healthcare repository. It sits under Section 9.4, Statistical Analyses, and carries a single instruction: "State whether individual participant data will be listed by measure and time point."